The `setup-zoom-webhooks` skill in the Zoom plugin for Claude (repository anthropics/knowledge-work-plugins) describes itself as "Background reference for Zoom event delivery over HTTP." It sets an order of use for Claude: the plugin's workflow skills are preferred first, and the webhook skill is consulted afterwards. The details it is meant to supply at that later stage concern verification, subscription and delivery of Zoom webhooks.